Two situations justify turning off thinking on the Claude Messages API, where thinking is the reasoning Claude does before it answers. The first is a short task whose speed has actually been measured at `low` effort and is still too slow. The second is existing code that was written and tested against responses with no thinking; leaving thinking off holds until that code can be tested again. Both apply only on models that allow it, such as Claude Haiku 5.5.